Ines has written a job for the anthropics/claude-code repository that cannot run under the usual permission setting, and the hardening check keeps failing. A teammate suggests turning the check off for her job.

The repository's CLAUDE.md rules that out: "Do not skip or weaken the check." It gives a different route. A job that cannot meet the egress-firewall runner protection (`runs-on: ubuntu-24.04-firewall`) or the auto permission mode protection (`--permission-mode auto` in `claude_args`) is added, with the reason, to the matching exemption table in `.github/scripts/check_workflow_hardening.py`.

Because her problem is the permission mode, Ines adds the job to `EXEMPT_FROM_AUTO_MODE` and writes down why. One condition comes with that table: a job listed in `EXEMPT_FROM_AUTO_MODE` must set no permission mode at all, so she removes any `--permission-mode` flag from the job instead of substituting another mode.